**Renaming or re-voicing a commerce agent affects its cache**

Changing a commerce agent's brand name, assistant name or brand voice alters the text that gets cached, and the same is true of the web search switch and the close-on-presentation setting. In the anthropics/commerce-agents reference code these are `brand_name`, `assistant_name`, `brand_voice`, `enable_web_search` and `close_on_presentation`. All five end up in the static system prompt or the tool list, so an edit to one means a redeploy and one missed cache read. They belong to `BaseAgentConfig` in `commerce_common/config.py`.